"Can we just run the same setup on a third cluster?" asks a platform engineer at an online language school. Tutors use Claude to look up lesson schedules on an internal MCP server, and two Kubernetes clusters already serve that connection. Each was deployed with a setup token.

The obstacle is a limit on certificate authorities (CAs). With MCP tunnels in Claude Enterprise, one tunnel can be served by several installs of the tunnel stack, but every install that uses a setup token adds a CA to the tunnel. A tunnel holds two CAs at most. The school's two clusters have therefore filled both places, leaving none for a third CA or for a CA replacement.

The recommended design for several clusters is to share your own CA between them. Separately, all installs together should total at most three tunnel clients, one for each pod or host.